**Picking a hook type in `settings.json` by what it should do**

When a hook for Claude Code or the Claude Agent SDK lives in `settings.json`, the action it needs to take decides its type. Posting to an endpoint calls for `"http"`. Having an LLM judge a prompt calls for `"prompt"`, while launching a verifier agent is the job of `"agent"`. To invoke a tool that a connected MCP server exposes, choose `"mcp_tool"`, and for a shell script, choose `"command"`. All five belong to filesystem hooks, which an SDK agent loads through its `settingSources` option.